**Q: token-doctor output: report only, or advice too?**

Both are available, though the advice step is optional. The token-doctor skill in the AI Adoption plugin, listed in the Claude marketplace, writes what its listing calls a "doctor-style terminal report" on where your Claude Code and Cowork spend goes. Beyond that report, it can optionally fan out parallel Haiku subagents, meaning several helper agents on a Haiku model working at the same time, over your top sessions. Those subagents produce habit-level recommendations. That extra pass is aimed at your top sessions, and the terminal report is what token-doctor writes whether or not you use the optional subagent step.